Why did the alert stay quiet? A bike-share operator's analyst can see the record plainly: a colleague marked a security check as failing at 2:05. Her rule runs every ten minutes and looks for events that happened in the last ten. The record landed in her system at 2:40, after every run that covered 2:05.

Activities from the Compliance API Activity Feed can arrive late. A Security posture detection rule should therefore cover the time since its last completed run, measured by `stored_at` (when you stored the activity in your security information and event management system) and not by `created_at`, unless that rule says otherwise.

Anthropic's sample queries leave this range out, so she adds it around them in her scheduler:

```sql
type == "org_security_control_attestation_updated"
AND status == "control_failed"
AND actor.type != "system_actor"
```

The first run after 2:40 then picks the activity up.